The 10-minute timeout check in the Anthropic SDK applies to non-streaming Messages API requests. The SDK validates that such a Claude request is not expected to run past 10 minutes. For work that is long-running, especially beyond that mark, the streaming Messages API and the Message Batches API are the options to consider, and a large `max_tokens` value should be avoided without one of them.